Three timestamps, two IDs, a fingerprint and a type label make up each certificate in the sample successful response below from the Claude API. They appear as `archived_at`, `created_at`, `expires_at`, `id`, `tunnel_id`, `fingerprint` and `type`, the last set to `"tunnel_certificate"`. This shape is returned by List Tunnel Certificates, part of the research-preview Tunnels API, which needs `anthropic-beta: mcp-tunnels-2026-06-22` and can change with no deprecation period.

```json
{
  "data": [
    {
      "id": "id",
      "archived_at": "2019-12-27T18:11:19.117Z",
      "created_at": "2019-12-27T18:11:19.117Z",
      "expires_at": "2019-12-27T18:11:19.117Z",
      "fingerprint": "fingerprint",
      "tunnel_id": "tunnel_id",
      "type": "tunnel_certificate"
    }
  ],
  "next_page": "next_page"
}
```